Where does the model name go? That question stalls a developer who is hand-writing a cURL request for a bike-shop repair estimator that calls Claude on Amazon Bedrock's `bedrock-runtime` endpoint.

It goes in the URL. The path has the form `/model/{model-id}/invoke`, and the slot takes the model's inference profile ID, meaning the base model ID with a routing prefix in front. For Claude Opus 5.5 with the `global` prefix:

```text
https://bedrock-runtime.us-west-2.amazonaws.com/model/global.anthropic.claude-opus-5-5/invoke
```

The JSON body then holds three fields: the version string `anthropic_version`, the `max_tokens` limit and the `messages` array.

```json
{
  "anthropic_version": "bedrock-2023-05-31",
  "max_tokens": 1024,
  "messages": [{"role": "user", "content": "What causes a chain to skip gears?"}]
}
```

The request is sent with the header `content-type: application/json` and signed with AWS credentials through cURL's `--aws-sigv4` option.